**What's the difference between `supports1m` and `prefer1m` in Claude Desktop on 3P? I set only `prefer1m` and saw no change.**

That result is expected, because `prefer1m` has no effect unless the entry offers 1M. Both are boolean attributes of an entry in `inferenceModels`, the model list for the picker. `supports1m` adds a 1M-context variant of the model to the picker, and you should set it only when your deployment accepts 1M-token context for that model. `prefer1m` reduces the model to one option in the picker and requests 1M from your provider. To get that single option, set both:

```json
[{"name": "claude-sonnet-5", "supports1m": true, "prefer1m": true}]
```